A car parts marketplace already sends listings to Claude in groups from PHP, and now the developer needs to switch on a beta feature for those bulk jobs. He expects to rewrite the whole pipeline around a different set of method names.

The change is small. In the Claude PHP SDK, the Message Batches API, which handles many message requests submitted together, is also available at `$client->beta->messages->batches`. That path uses the same names as `$client->messages->batches`, and it takes a `betas:` argument on both `create()` and `resultsStream()`:

```php
$batch = $client->beta->messages->batches->create(requests: $requests, betas: $betas);

// after processingStatus === 'ended'
foreach ($client->beta->messages->batches->resultsStream($batch->id, betas: $betas) as $entry) {
    // match on $entry->customID
}
```

Here `$betas` holds the betas he is enabling. His request keys (`customID`, `params`), his polling with `retrieve()` and his checks on `$entry->result->type` keep their existing names.